**`claude-fable-5-2` and `claude-mythos-5-2` in the Anthropic C# SDK**

`claude-fable-5-2` and `claude-mythos-5-2` are two models that the Anthropic C# SDK added in version 13.7.0, released on 2026-11-09. That version also added filtering and grouping by parent organization to the usage and cost reports. A new webhook event, `user_profile.program_status_updated`, came in the same release, and organization webhook endpoints were updated to accept it.